Farah, an operations lead who holds the Owner role in her Claude organization, filled in a Datadog API key so that Claude could pull metrics into incident channels. Her browser tab closed right after she submitted the form, and she isn't sure the setup went through.

What she added is a Claude Tag connector, which gives Claude its own credential for a tool so it can act in that tool from Slack channels. Connectors are managed in **Organization settings > Claude Tag**, under **Claude's access**. To verify the save, Farah opens the **Claude's connectors** tab and looks for the connector under **Services** or **Custom hosts**. A saved connector appears in one of those two groups.

Being listed doesn't prove that Claude can use it yet. On the connector's page, a credential marked **Not enabled** is stored but unusable until she clicks **Enable** beside it and confirms.